Chromatography data in the Allotrope Simple Model (ASM), a JSON-based standard for laboratory instrument data, is captured through the key fields `chromatogram-data-cube`, `peak-width`, `peak-height`, `peak-area` and `retention-time`, the last of which is measured in minutes. When the instrument-data-to-allotrope skill of Anthropic's bio-research plugin covers this technique, the schema it cites is the liquid chromatography one, `liquid-chromatography/REC/2023/09/liquid-chromatography.schema.json`.